**Q: For Zoom Canvas data tables, which tools deal with the table as a whole rather than its rows or columns?**

Three tools in the Zoom Canvas listing on the Claude marketplace work at the table level:

```
canvas_data_table_create_data_table
canvas_data_table_list_data_tables
canvas_data_table_update_metadata
```

Read by their names, the first creates a data table, the second lists data tables, and the third updates metadata. All three begin with the prefix `canvas_data_table_`, which the listing's column and row tools share, so the end of each name is what tells them apart. Managing data tables is one of the things the listing says Claude can do once Zoom Canvas is connected.